A genealogy app draws a timeline bar for each batch of parish records being indexed. Near the spending cap, one bar appears already paused with no start time and crashes the renderer, while others get painted as failed.

Each batch is a dynamic workflow run in Claude Managed Agents (beta), a group of threads that the agent starts for many-piece work. When the session reaches its budget, every open run pauses and stays open, and each one not already idle gets a `workflow_run.status_idle`. Paint that as paused, since nothing has ended.

The startless bar has a cause too. A model request still in flight can start a run during the pause, and that run's first status event might be `workflow_run.status_idle` with no `status_running` before it. Allow several segments per bar as well: a run can pause and resume more than once, the two events alternating.